Months after launch, a sheet-music publisher needs to push a small change to the Argo CD app that connects Claude to its catalog server. The credential used on installation day is long gone, and the developer worries that the sync will fail without it.

The app is the MCP tunnel stack in Claude Enterprise, installed with a setup token. Every full Argo CD sync does run the stack's setup component, with two exceptions: `setup.skip` is `true`, or you use your own server certificate. Running again isn't a problem for a setup-token install, though. Once the component has completed one successful run, it makes no API call, so later syncs work without the token.

Installs that use their own certificate authority follow a different rule: they set `setup.skip: true` after the first sync and sync again.